`includeGitInstructions` and `attribution` are Claude Code settings that help when your CLAUDE.md instruction file sets its own commit or pull request rules. Claude Code adds some guidance on its own, and your instructions can end up competing with it. Use `includeGitInstructions` to turn off the built-in commit and pull request rules. Use `attribution` to change the attribution text.